**`awsAuthRefresh`: when it runs**

`awsAuthRefresh` is a Claude Code setting for Amazon Bedrock that holds a command for renewing AWS credentials. Claude Code runs that command only when it detects that the credentials are expired. Detection happens in one of two ways: locally, from the timestamp on the credentials, or when the API returns a credential error. After the refresh, Claude Code retries the request using the refreshed credentials. The setting belongs in the Claude Code settings file.